**`client.beta.messages.tool_runner` followed by `until_done()` (Python)**

`client.beta.messages.tool_runner` builds the Python SDK's beta tool runner, which executes the tools that Claude calls. Calling `until_done()` on the result gives back the final message, whose text blocks hold the answer. In the example, `get_weather` and `calculate_sum` are functions defined earlier with the `@beta_tool` decorator.

```python
client = anthropic.Anthropic()
runner = client.beta.messages.tool_runner(
    model="claude-opus-5-6",
    max_tokens=1024,
    tools=[get_weather, calculate_sum],
    messages=[{"role": "user", "content": "What's 15 + 27?"}],
)
final_message = runner.until_done()
for block in final_message.content:
    if block.type == "text":
        print(block.text)
```